# Worked example: pricing 50 requests to Claude Opus 5.6

A code-analysis tool sends 50 requests to Claude Opus 5.6 (`claude-opus-5-6`). Each request repeats the same 200k tokens of repository text, adds 2k new input tokens, and produces 1k output tokens. Prices are per million tokens (MTok).

| Item | Claude Opus 5.6 price |
| :-- | :-- |
| Input | $4 |
| Output | $20 |
| 5-minute cache write | $5 |
| 1-hour cache write | $8 |
| Cache read | $0.20 |

**Base prices.** Input totals 50 × 202k = 10.1M tokens, or $40.40. Output totals 50k tokens, or $1.00. The run costs $41.40.

**Batch API.** Batch requests are discounted 50% on both input and output, giving $20.20 + $0.50 = $20.70.

**Prompt caching.** With caching, the repeated text is billed as a cache write and then as cache reads. Assume one write and 49 reads:

- 5-minute write: 0.2M × $5 = $1.00
- Reads: 9.8M × $0.20 = $1.96
- New input: 0.1M × $4 = $0.40
- Output: $1.00

The total is $4.36. Choosing the 1-hour write raises the first line to $1.60 and the total to $4.96.

**Repeating the estimate for another model.** The $0.20 read price is 5% of the $4 base input price, and that percentage is model-specific. Claude Opus 5.6 shares 5% with Claude Opus 5.5, Claude Sonnet 5.6 and Claude Sonnet 5.5. Reads cost 2.5% of base input on Claude Fable 5.2, Claude Mythos 5.2, Claude Fable 5.1 and Claude Mythos 5.1, and 10% on other models.